**New to Claude Managed Agents. Do I have to write my own file and shell tools before the agent can do anything?**

No. Claude Managed Agents has an agent toolset, a group of built-in tools that the agent uses inside its sandbox, the environment where a session's tools run. The set contains eight tools:

- bash
- read
- write
- edit
- glob
- grep
- web fetch
- web search

An agent that has to search a project with grep, edit a file, run a command in bash and look something up on the web can do each of those steps with tools from this built-in set.